**Unrecognized model ID warning and the assumed context window**

Claude Code's warning that it doesn't recognize your model ID can name the context window it assumed. When the model's real window differs, give Claude Code the real window. A related case involves a custom `ANTHROPIC_BASE_URL`: if the error starts with `Prompt is too long · automatic compaction failed`, set the model's context window or update to v2.1.299 or later. Before v2.1.299, Claude Code ended the turn with that message near the assumed 200K window instead of sending the request.